**Building a request type for token counting**

Aiko is writing a typed wrapper for her team's backend. She wants one function that measures a request before it goes out, and she needs to know which fields the struct must carry and which may stay empty.

Her function calls the beta `POST /v1/messages/count_tokens` endpoint of the Claude API, which counts a Message's tokens without creating it. Two body parameters form the base: `messages`, the input conversation, and `model`, the model that would complete the prompt.

These parameters are optional: `billing_policy`, `cache_control`, `compaction`, `context_management`, `mcp_servers`, `output_config`, `resumption`, `speed`, `system`, `thinking`, `tool_choice` and `tools`.

Aiko notes two rules in her comments. The counting endpoint accepts `billing_policy` and `compaction` but ignores them, and `compaction` cannot be combined with `context_management`.